The identifier `code_execution_20260521` names the newest release of the code execution tool, which lets Claude run Bash commands and work with files in a sandboxed container during a Messages API request. It is one of three current versions, along with `code_execution_20250825` and `code_execution_20260120`, and each version builds on the one before it. Every supported model accepts all three. On Claude Haiku 4.5, programmatic tool calling and REPL state persistence aren't available, so the two newer versions behave like `code_execution_20250825` on that model.

```python
tools=[{"type": "code_execution_20260521", "name": "code_execution"}]
```